**Decoding is not enough: the signed JWT from a Claude sign-in**

An app that uses signing in with Claude (beta) receives a signed JWT and has to validate it before relying on anything inside. The issuer `https://identity.anthropic.com/users` is under `iss`, and the app's client ID is under `aud`. Issue, expiry, and not-valid-before times are `iat`, `exp`, and `nbf`, while `jti` uniquely identifies the token. This JWT is the ID token, and the version returned by a refresh holds a smaller set of claims.